# Troubleshooting: memory content is missing, or list pages are short (Claude API on Amazon Bedrock)

These entries cover the beta memory store operations of the Claude API on Amazon Bedrock. A memory store holds memories, which are text documents, and each memory's text is returned in its `content` field.

## Symptom: a list, create or update response has no text, but a retrieve response does

**Cause.** The optional `view` query parameter (type `BetaManagedAgentsMemoryView`) controls whether a `memory` or `memory_version` in a response includes `content`. When a request omits `view`, list, create and update operations fall back to `basic`, and retrieve operations fall back to `full`. The same memory therefore looks different depending on which operation returned it.

**Fix.** Either pass `view=full` on the operation you are using, or fetch the memory with Retrieve a Memory, which includes `content` by default.

## Symptom: Retrieve a Memory returns `"content": null`

**Cause.** The default on this endpoint is `full`, so check whether the URL carries `view=basic`. A shared helper function that appends the same query string to every memory request is one place to look.

**Fix.** Remove the parameter from the retrieve request, or set it to `full`.

## Symptom: a list call returns no more than 20 items

**Cause.** Setting `view` to `full` caps list operations at 20 items per page. This is expected behavior, and it does not mean that the store holds only 20 memories.

**Fix.** If you need every memory's text, read the remaining pages. If you need the text of only a few memories, list with the default `basic` view, pick out the ones you want, and retrieve each of them individually.